**Worked example: splitting project messages by billing product**

An administrator wants to know how many project messages fall under each billing product. The data comes from the Claude API's beta Get Project Usage endpoint, which lists projects in the new projects experience. Two prerequisites apply: a Claude Enterprise plan for the organization, and the `read:analytics` scope on the API key.

Each row's optional `product` field answers the question. It states which product the project's usage bills under, and it is assigned once, when the project is created, for the project's entire life. A project therefore stays in the same bucket from one report to the next.

The endpoint cannot do the split itself. `product` is an output field only: neither `group_by[]` nor `filter[]` accepts it as a dimension here. The administrator requests the rows with neither parameter, authenticating with the key as a Bearer token:

```bash
curl https://api.anthropic.com/v1/organizations/analytics/projects \
    -H 'anthropic-version: 2026-10-21' \
    -H "Authorization: Bearer $ANTHROPIC_API_KEY"
```

After collecting the `data` rows from all pages into a list named `rows`, a few lines of Python finish the job:

```python
by_product = {}
for row in rows:
    name = row.get("product") or "unknown"
    by_product[name] = by_product.get(name, 0) + row["message_count"]
```

Suppose that three rows arrive: a `claude_code` project with 40 messages, a `chat_cowork_unified` project with 25, and one with 5 messages and no `product` key. The result is 40, 25 and 5, with the last under `"unknown"`, a label that the script chooses and the API does not send.